**Decision guide: what a Linked billing app's status tells you to do next**

Start at the OAuth apps page of the Claude Console (platform.claude.com/customers/oauth-apps), which shows a status for every app. Linked billing lets customers link their organizations to your app so that Anthropic charges them for the requests you bill to them.

**The status is Testing.** You haven't published the app. Every new app begins here, and linking is restricted to the test users you name. If you still need feedback, stay in testing. If you want customers, prove your domain and publish.

**The status is In review.** Anthropic is looking at either the app or a change you made to it.

**The status is Not approved.** Anthropic completed its review of the app or the change and did not approve it.

**The status is Active.** The app is live, and any eligible customer can link to it.

Three questions shape the decision to publish:

1. *Do you have the access?* Publishing and managing test users require the Admin role in your organization, plus an app already set up for Linked billing.
2. *Will there be a review?* Normally Anthropic reviews a published app. The exception is an organization that Anthropic invoices for its API usage, whose app skips the review.
3. *Can you accept beta conditions?* Claude Platform OAuth, which includes Linked billing, is a Beta Service governed by your agreement with Anthropic, such as the Commercial Terms of Service, and by the Service Specific Terms. As prerelease software, its endpoints, parameters and behavior can change, and it might not be suitable for production use.